**The param shared by all MCP requests**

A developer building requests for a Model Context Protocol (MCP) server on protocol version 2026-07-28 has one param that is common to requests of every kind: a `_meta` object of type `RequestMetaObject`. It cannot be left out, because the schema marks it as required. `RequestMetaObject` is the request-specific metadata type, which holds values such as the protocol version and the client's capabilities. The schema type that captures these common request params, with `_meta` as its only field, is named `RequestParams`.